**Pull request description: add an eval runner for the Claude ticket summarizer**

*What this adds.* This change introduces `scripts/eval_summarizer.py`, the runner for our summarizer's eval. An eval is a set of inputs, a way to run the Claude app on each one, and a way to grade each output. The script loads the inputs, calls the app on every one, grades what comes back, saves per-case results to disk and ends by printing a summary line. That line shows the headline score together with a confidence interval, so a reviewer can judge whether a result is signal or noise.

*Why a Click CLI.* An eval runner has no mandatory shape: a script, a test file or anything else that suits the repository will do, provided it stays simple and follows the codebase's idiom. Our `scripts/` directory already holds Click CLIs, so this is one more. A repository where everything is pytest would get a pytest test instead.

*Where results go.* We had no earlier results layout, so the runner uses the default, `.claude/hillclimb/<flow>/baseline/`. If we later run the hillclimb loop, which adds further variants of the flow, it will create `v1/`, `v2/` and so on under the same parent.

*Speed.* Cases run concurrently. An `asyncio.Semaphore` set near our account's rate limit bounds the number of requests in flight, which brings a full pass down to minutes instead of hours and makes repeated iteration practical.

*Durability.* Each result row is saved as soon as its case finishes. One batch write at the end would mean that a crash partway through discards every case that had already completed.